A check that tests only for `null` can miss unattributed cost in Claude Enterprise Analytics API reports grouped by `model`. Before November 1, 2026 (UTC), some rows for items without a model, such as code execution, hold a string where `null` would otherwise be. Normalizing at load time in Python handles both cases:

```python
model = row["model"]
if model == "no-model":
    model = None
```

That string is `"no-model"`, and it should be treated the same as `null`.